**Decision guide: where to look for results, full viewer or lite report**

An eval hill-climbing run (`/claude-api hillclimb`, which iterates on a Claude app against a fixed eval) produces an HTML report from one of two builders: the full viewer or the lite report. Which one is available decides where each piece of information is found.

*To compare rounds.* The status table lists each round's change, scores, performance and cost. With the full viewer, open `report.html#tab=summary`. The Summary tab is that very table, with sorting added and the diff drawer a single click away. With the lite report, the HTML displays the primary metric and no other, so the markdown version of the table is the one to read. It alone carries the guardrail, performance, `$/run` and `spend` columns.

*To get cost figures.* `$/run` and `spend` both trace back to `cost_usd`. If the full viewer is on disk, it derives `cost_usd` itself. If it is not, the value has to be computed from the `model` × `usage` of every result row.

*To learn what is winning and why.* The file `narrative.md` holds a running executive summary of the run. The full viewer renders it in its NARRATIVE panel. Lacking the full viewer, open `narrative.md` directly. In both setups, a current file lets the user, or a session that resumes the work, take in the state of play on one screen at any moment.

| Need | Full viewer | Lite report |
|---|---|---|
| Status table | Summary tab | markdown table |
| `cost_usd` | derived by the viewer | computed from `model` × `usage` |
| Summary of the run | NARRATIVE panel | `narrative.md` |